**Q: Base URL for the Zoom Calendar API? And where does the official spec live?**

The Calendar reference in the partner-built Zoom plugin (GitHub repository anthropics/knowledge-work-plugins) gives the base URL as `https://api.zoom.us/v2`. Calendar endpoint paths such as `/calendars/colors` are appended to it:

```
GET https://api.zoom.us/v2/calendars/colors
```

The same reference names the canonical OpenAPI JSON as https://developers.zoom.us/api-hub/calendar/methods/endpoints.json. That JSON is the Zoom API Hub document for the Calendar product area, and the plugin's endpoint list mirrors it. For authentication details, the Calendar reference points to a separate file named `authentication.md` in the same folder.